An Agent Skill can grow without Claude loading all of its content every time. Extra material goes into bundled files, and a line with a relative path tells Claude when to open one:

```markdown
If you need to fill out a PDF form, read ./forms.md and follow its instructions.
```

Claude reads `forms.md` only if the task calls for it. That pointer sits in the markdown body of the file every Skill begins with, below the YAML frontmatter where `name` and `description` are enclosed by `---` lines. The file is `SKILL.md`, and a basic Skill consists of it alone.